**No `Thinking` property means no thinking, right? That's how I've always read our C# requests.**

That reading was correct for Claude Opus 4.8 and Claude Opus 4.7: with the Anthropic C# SDK, a `MessageCreateParams` that left `Thinking` out got a reply with no thinking. Claude Opus 5 treats the identical request differently. Thinking is on by default there, so an omitted `Thinking` runs adaptive thinking, the mode in which Claude decides for itself when and how much to think. The result matches sending `ThinkingConfigAdaptive` explicitly.

If you depended on the omission to keep thinking off, Claude Opus 5 needs an explicit `ThinkingConfigDisabled`. It accepts that only at effort `high` or lower and returns a 400 at `xhigh` or `max`.